An internal auditor asks which release of a lookup table a flagged claim was checked against, and when that table was downloaded. In the fraud-detection skill of Anthropic's anthropics/healthcare repository, every reference table lives as a named table in one DuckDB database file:

```
~/.claude/data/healthcare/fraud-detection/data-cache/reference/<q>/reference.duckdb
```

The auditor's answer sits next to that file, in the sibling `reference.meta.json`. It records provenance in four fields: sourceUrl, release, rows and fetchedAt. The release and fetchedAt fields cover her two questions, while sourceUrl shows where the data came from and rows gives its size.

If she cannot find the files at that path, the team may have relocated them. The parent directory `~/.claude/data/healthcare` can be overridden with the `$CLAUDE_HEALTHCARE_DATA` environment variable, so its value is the place to check.